Suppose a summarization job sends only a few Claude API calls each minute, but every call carries a very long document. The request count is low, yet the job can be rejected for going over its input tokens per minute (ITPM) allowance. Generating too much text can likewise exceed output tokens per minute (OTPM), and a burst of tiny calls can exceed requests per minute (RPM). All three overruns produce the same status, HTTP 429 Rate Limited, whose error type is `rate_limit_error`.